A Claude API request may qualify for Priority Tier, the legacy prioritized tier tied to an existing capacity commitment, and still exceed the Priority Tier limit. To detect eligibility in either case, check whether the response to a `service_tier="auto"` request carries headers beginning with `anthropic-priority-`, for example `anthropic-priority-output-tokens-limit`. To learn which tier was actually assigned, read `service_tier` in the response's `usage` object.